Telling the declined attempt from the answering one in a Claude API response comes down to reading each attempt's `type` and `model`. In an example from server-side fallback (beta), which retries refused requests on another model, the declined attempt looks like this:

```json
{
  "type": "message",
  "model": "claude-fable-5",
  "input_tokens": 535,
  "output_tokens": 0,
  "cache_read_input_tokens": 0,
  "cache_creation_input_tokens": 0
}
```

Next comes an entry with `"type": "fallback_message"` and the same six fields, reporting 412 input and 264 output tokens for the answering model, the same figures as top-level `usage`. Both entries are items of `usage.iterations`.